Claude Fable 5.2 is listed at $8 USD per million input tokens and $40 USD per million output tokens. Prompt caching has three further rates on this model. A cache write with the 5-minute duration costs $10 USD per million tokens, a cache write with the 1-hour duration costs $16 USD per million, and a cache read costs $0.20 USD per million. Cache read prices differ by model, so the $0.20 figure applies to Claude Fable 5.2 specifically.